**Where Claude Haiku 5.5 was offered on day one**

Claude Haiku 5.5 (`claude-haiku-5-5`) did not start out on a single platform. When it launched on October 7, 2026, developers had five ways to call it:

1. The Claude API
2. Claude in Amazon Bedrock
3. Claude Platform on AWS
4. Claude Models on Google Cloud (Google managed)
5. Claude in Microsoft Foundry

The Google Cloud entry named at launch was specifically the Google-managed offering, and AWS appeared twice, once through Amazon Bedrock and once through Claude Platform on AWS.